Webhook setup for the Sentry autofix quickstart (anthropics/claude-quickstarts) comes last, only after the command-line path works. In Sentry, the user opens Settings > Developer Settings > New Internal Integration, sets the webhook URL to `<tunnel>/webhooks/sentry`, and checks `issue` under Webhooks. The integration's Client Secret goes in `.env` as `SENTRY_CLIENT_SECRET`, and then the user runs `npm run dev`. If the `issue` checkbox is disabled, the integration lacks read permission on issues and events, which has to be granted under Permissions first.